**Two traceable APIs and how far each one reaches**

OpenTelemetry support on Claude Platform is defined for two APIs, the Messages API and Managed Agents. OpenTelemetry is a vendor-neutral tracing standard: a *trace* records one request's path through a system, and each *span* in it marks one step, such as a model request or a tool use. The two APIs differ in how many platforms support tracing them.

The Messages API has the wider reach, at seven platforms. Its requests can be traced on the Claude API, Microsoft Foundry, Claude Platform on AWS, Amazon Bedrock, Amazon Bedrock (bedrock-runtime), and both Claude Models on Google Cloud offerings, Anthropic managed and Google managed. On each of them, any model qualifies.

Managed Agents is the API for agent sessions, and a traced session has a span for each Sessions API request and a turn span for each agent turn. Its reach is three platforms. The status is "Available" on the Claude API, Claude Platform on AWS and Claude Models on Google Cloud (Anthropic managed). The remaining four platforms have no Managed Agents entry: Amazon Bedrock, Amazon Bedrock (bedrock-runtime), Claude Models on Google Cloud (Google managed) and Microsoft Foundry.

Seven platforms for one API and three for the other make ten supported combinations of platform and API. All ten cover all models. No platform offers OpenTelemetry for an API while restricting it to certain models, so a combination that is available needs no further model check.

For planning, a Messages API application can expect OpenTelemetry support on any of the seven platforms. An application built on Managed Agents has to confirm that its platform is one of the three.